The lockfile `claude-lock.json` is the memory of `ant apply`, the `ant` CLI command (version 1.30.0 or later) that creates and updates Claude API resources from files. It stores the ID of the resource that each file created. A later run, on your machine or in CI, reads it to find those resources and update them. If the lockfile isn't committed with your files, that run has no record of them and creates them again. The first run writes the lockfile into the current directory, so run the command from the repository root.

```bash
ant apply agents/summarizer.md
```